A warehouse assistant gives Claude two tools: a custom stock lookup that runs in the developer's application, and the code execution tool, the Claude API's sandbox for Bash commands and file operations. In some responses, the developer sees a code execution call with no result and suspects a bug.

This is expected behavior. Normally the API runs commands server-side and returns their results within the same request. The exception is when Claude calls a client tool, meaning one that the developer's code runs, alongside code execution. The API then returns the code execution call without its result.

To continue, the application runs the stock lookup and sends back the `tool_result` blocks for its client tools. The code execution result arrives in a later response, after those blocks are sent. The application doesn't run the sandbox command itself or supply a `tool_result` for it.